**What comes back after asking for more room**

A hotel-software developer, Tomás, shows a room-availability grid in Claude and lets staff click to give it more space. He wants to know what his code receives when Claude says yes and when it says no.

The grid is a view, one rendered instance of his MCP App's UI. His click handler calls `requestDisplayMode` from the MCP Apps SDK with `fullscreen`. If Claude grants the request, the returned `mode` is `fullscreen`, the view moves, and it then receives host context changes with the new `displayMode` and size. If Claude refuses, the returned `mode` is the view's existing mode, such as `inline` for a view in the conversation, and the view doesn't move.

Because the new size arrives after the move, Tomás redraws the grid on the `hostcontextchanged` event and reads the size from `containerDimensions`.